Model-context updates are data that an MCP App widget makes available for Claude to read through a tool call; they do not arrive with the user's message. When a Claude conversation holds several live copies of one MCP App widget, because Claude called the rendering tool more than once, each copy sends its model-context updates independently of the others. Each copy also sends messages on its own.